Code Review is Claude's review option that responds to GitHub pull request activity, depending on the repository's setting, or to an `@claude review` comment. It runs on Anthropic infrastructure. Organizations on a Team or Enterprise plan with GitHub repositories can use it once an Owner or Claude Ship admin turns it on. It isn't available with Zero Data Retention enabled or the HIPAA configuration applied, and it isn't yet available with customer-managed encryption keys (CMEK).